An unrecognized model ID in Claude Code, such as an alias defined by an LLM gateway, gets a context window that Claude Code assumes for it. When you haven't set an auto-compact window (the limit on how full the context can get before compaction), the session compacts at that assumed window. If the assumption differs from the model's real context window, give Claude Code the correct size.